Renzo, an infrastructure engineer, has the April billing export in his downloads, the spreadsheet matching resource tags to teams in an old email, and March's cost write-up somewhere else. He wants Claude to analyze the bill without being handed each piece separately.

The cloud cost anomaly workflow in Claude Cowork starts with a working folder. Renzo drops three files into one folder, the billing CSV, the tag-to-team mapping, and last month's report:

```
Infra / cloud-cost / 2026-04
  aws-cur-2026-04.csv
  tag-team-map.csv
  2026-03-anomaly-report.md
```

He then gives Claude access to that folder in the Claude desktop app. Together, the files supply Claude with the baseline to compare against and the ownership map that says which team is responsible for what. When the analysis finishes, the anomaly report is written back to the same folder.